**Three help-desk tickets, three different calls (Claude Enterprise)**

An IT help desk for a Claude Enterprise organization receives three tickets that all ask for "more room." Each maps to a different operation. The spend calls belong to the Spend Limits API and need an Enterprise Admin API key with `write:spend_limits`.

**Ticket A: a manager wants an engineer's monthly cap raised, and the engineer has filed no request.** Write a per-user override, meaning a limit on that one member. With the Python SDK:

```python
client = anthropic.Anthropic()

spend_limit = client.beta.organization.spend_limits.set(
    scope={"type": "user", "user_id": "user_01AbCdEfGh"},
    amount="500000",
    period="monthly",
)
```

The `scope` value identifies the member, and `amount` is a string counted in minor units such as cents. The response makes `spend_limit.id` and `spend_limit.amount` available.

**Ticket B: an analyst's own increase request is pending, and the answer is yes.** Use `POST /v1/organizations/spend_limit_increase_requests/{id}/approve`, which writes the override and resolves the request together. Handling this ticket with `POST /v1/organizations/spend_limits` would change the cap and leave the analyst's request pending.

**Ticket C: a responder on an open incident needs broader access.** A higher cap does not address this, because spend and access are changed separately. Access comes from an incident-responders group, provisioned in advance, whose custom role grants it. Add the member for as long as the incident lasts:

```python
member = client.beta.organization.rbac_groups.members.add(
    "rbac_group_01UvWxYzAbCdEfGhIjKlMn", user_id="user_01AbCdEfGh"
)
```

The returned `member` holds `user_id` and `rbac_group_id`. Should the same responder also need more spend, that is a second action: record the current cap, then raise it as in Ticket A.